**Q: Where does the PDF itself go in a request to Claude on Amazon Bedrock? Do I put the file path somewhere in the message?**

The message carries the file's bytes. They belong in the `"source"` field of the `"document"` object, the content block used for PDFs, written as `"source": {"bytes": file_bytes}`. The path is used earlier, when your Python code opens the file and reads it as binary data:

```python
with open("./earth.pdf", "rb") as f:
    file_bytes = f.read()

{"document": {"format": "pdf", "name": "earth", "source": {"bytes": file_bytes}}}
```

Pay attention to the nesting: `"source"` is a dictionary with a `"bytes"` key, and the PDF's contents are the value of that key. It's a required field, together with `"format"` (set to `"pdf"`) and `"name"` (the filename without its extension).